**After a reorg I scripted renames for our Claude Enterprise groups. Half worked, the other half came back 400. What differs?**

Look at each failing group's `source_type`. Groups marked `scim` were provisioned by your identity provider, which owns them, and the Admin API answers a rename of such a group with 400. Groups marked `direct`, the ones your enterprise created itself, can be renamed with `POST /v1/organizations/rbac_groups/{rbac_group_id}` and a key carrying the `write:rbac_groups` scope. This Python SDK example skips SCIM groups; its `retrieve` call needs `read:rbac_groups`:

```python
client = anthropic.Anthropic()

group = client.beta.organization.rbac_groups.retrieve("rbac_group_01UvWxYzAbCdEfGhIjKlMn")
if group.source_type == "direct":
    client.beta.organization.rbac_groups.update(group.id, name="Platform Engineering")
```

The endpoint changes `name` and no other field.